When a smart-home hub goes offline, the voice assistant built on top of it drops the whole conversation, because its code throws as soon as the light-switch function fails. The developer wants the assistant, running on `claude-opus-5-6` through the Claude API, to stay in the conversation.

The light switch is a client tool, meaning the app's code runs it when Claude sends a `tool_use` block. If such a tool fails, or the call itself is invalid, the app still replies with a `tool_result` block and sets `is_error` to `true`:

```json
{
  "type": "tool_result",
  "tool_use_id": "toolu_01A09q90qw90lq917835lq9",
  "content": "Hub offline. Ask the user to check its power.",
  "is_error": true
}
```

Claude might then send a new `tool_use` block for the same tool. Since the hub may stay offline, the loop should limit how many retries it allows.